**`evaluation_results_detailed_level_two.csv` in the Claude Cookbook RAG guide**

`evaluation/csvs/evaluation_results_detailed_level_two.csv` is the per-question output of the Level 2 (Summary Indexing) evaluation in Anthropic's Claude Cookbook guide to retrieval augmented generation (RAG), published July 2, 2024. Each row pairs an evaluation question with its retrieval precision, retrieval recall, Mean Reciprocal Rank (MRR) and end-to-end correctness. The Python notebook builds a pandas DataFrame from the evaluation outputs and writes it with `index=False`:

```python
df = pd.DataFrame(
    {
        "question": [item["question"] for item in eval_data],
        "retrieval_precision": precisions,
        "retrieval_recall": recalls,
        "retrieval_mrr": mrrs,
        "e2e_correct": e2e_results,
    }
)
df.to_csv("evaluation/csvs/evaluation_results_detailed_level_two.csv", index=False)
```